Fixing one bug costs a game studio's tools programmer three windows: the ticket in the browser, the code in his editor, the test run in a terminal. He copies the bug description across by hand and loses his place whenever he flips back to reread it.

Claude Code can work an issue end to end. In a single conversation it reads the ticket, implements the fix and validates it, with no switching between tools. The condition is that the issue tracker is connected via MCP, the open standard through which Claude Code reaches the tracker. That connection is a one-time configuration in a `.mcp.json` file. Tasks such as fixing a failing test or running `/init` need no setup, but this one does. With the tracker connected, he can ask Claude Code about his assigned issues and tell it to fix one.